During exam week, a network-security training site sees traffic spike. Students whose questions were normally picked up by a backup model start getting plain refusals instead, although nobody changed the request code. The team had planned capacity only for the main model.

A backup model with no spare capacity produces exactly this symptom. The site uses server-side fallback, the Claude Messages API beta that reruns a refused request on another model within one call. Every attempt counts against the rate limits of the model that runs it, so the fallback attempt draws on the fallback model's limits. When that model has no room, the caller receives the refusal.

The remedy is to estimate how many refusals to expect at peak and size the fallback model's limits for that number. A rate limit on the first model is a different case: it comes back as usual, and no fallback runs.